**Which setting do I need? A decision guide for Claude Code 2.1.349**

Several changes in Claude Code 2.1.349 come with a variable or setting. Find your situation below.

**You want to pick the model behind web search.** Set `CLAUDE_CODE_WEB_SEARCH_MODEL`, new in this release. The model you name runs web searches and summarizes the results.

**Your `PostToolUse` hook sees little or no output from a command with `sleep`.** Commands with a long `sleep` now run on every provider rather than being blocked, and they move to the background at their timeout or when you send a message. The hook loses output when that move happens. `CLAUDE_CODE_DISABLE_BACKGROUND_TASKS=1` avoids the loss, but choose it only if you can give up all background tasks.

**Variables are missing in a sandboxed Claude Desktop session.** Set `env` in settings. Sandboxed sessions on macOS and Linux run shell startup files in an empty folder, which also stops project-only aliases and functions from loading. Relatedly, if your shell reads a file like `.zshenv` for every command, expect a question before a Bash command that sets a variable runs outside the sandbox, or a refusal in `claude -p`.

**The VS Code chat or plan tab feels narrow.** In the new look, set `claudeCode.transcriptWidth` to `full` so the chat fills the panel. The plan tab follows that setting too.

**VS Code says `~/.claude/CLAUDE.md` no longer loads.** The one-time notice means `CLAUDE_CONFIG_DIR` is set.

**You worry about unsaved files in VS Code.** Autosave now also saves a file before Claude reads it with simple commands such as `cat` or `head`, and before some `sed` edits.